**Q: To pin my MCP server's tools, I figured I'd add `mcp-client-2026-09-15` on the first turn only, next to the old flag. Enough?**

No, that falls short in two ways. For Claude's MCP connector (beta), `mcp-client-2026-09-15` is sent in place of `mcp-client-2025-11-20`, and it goes on every request in the conversation, later turns included.

The flag is also only half of the job. Each assistant message must go back unchanged, with its `mcp_tool_listing` blocks still in it, so any code that trims messages before resending them needs a review.

Pinning matters on Claude Opus 5.6, Claude Sonnet 5.6, Claude Fable 5.2 and Claude Mythos 5.2, where a change to a server's tools counts as a history edit and can cause a 400. The beta is available on the Claude API and Claude Models on Google Cloud (Anthropic managed).